**Q: When we hand a half-finished chat from Claude Sonnet 5.5 to Claude Opus 5.6, we tidy up the transcript first. It's a new model anyway, so why the 400?**

Changing models doesn't exempt the older thinking blocks. For conversations arriving from Claude Sonnet 5.5, Claude Opus 5.5, or Claude Sonnet 5.6, the prefix check on Claude Opus 5.6 also covers blocks from before the switch. The check fails if the `system` prompt, `tools`, or messages ahead of a returned block changed, and tidying the transcript changes the messages. You may not have seen this earlier because, on Claude Sonnet 5.5 and Claude Opus 5.5, a request with edited history might return no error. Claude Sonnet 5.6 already has the same append-only rule. Keep earlier turns unchanged across the handoff too.